**Why does this code execution result have no `stdout`?**

*My parser expects every code execution result in the beta Messages API to have `stdout`, but one has `encrypted_stdout` instead. Is it malformed?*

It is a valid, separate variant. In the beta Messages API, an `encrypted_code_execution_result` carries the output and exit code of Python code that Claude ran with the code execution tool, with standard output in encrypted form, and it is sent back in a later request. It has `encrypted_stdout` where the plain `code_execution_result` has `stdout`. The other fields match: a `stderr` string, a numeric `return_code`, and a `content` array of `code_execution_output` entries, each with a `file_id`. Both variants go in the `content` of a `code_execution_tool_result` block, so read the inner `type` before accessing either output field.